**Shipping an already packaged MCP server with a plugin**

If an MCP server is available as a bundle ending in `.mcpb`, or in the older extension `.dxt`, a Claude Code plugin can include it by reference. Either place the bundle in the plugin and give its path, or supply an `https://` URL for it. The `name` field of the manifest inside the bundle determines what the server is called. The reference goes in `.claude-plugin/plugin.json`:

```json
{"name": "my-plugin", "mcpServers": "./servers/db.mcpb"}
```

The package format is MCPB, and the manifest key that takes it is `mcpServers`.